A recipe site gets one odd reply from Claude among thousands of calls and wants to report it to Anthropic. The developer has only a timestamp and an internal counter, and starts designing a scheme for tagging prompts with tracking codes.

Claude Platform already supplies an identifier. In the Anthropic TypeScript SDK (`@anthropic-ai/sdk`), most methods, `client.messages.create()` among them, return an object with a `_request_id` property. The SDK fills it from the `request-id` response header.

```typescript
import Anthropic from "@anthropic-ai/sdk";

const client = new Anthropic();

const message = await client.messages.create({
  max_tokens: 1024,
  messages: [{ role: "user", content: "Suggest a soup using leeks" }],
  model: "claude-opus-5-6"
});
console.log(message._request_id); // req_018EeWyXxfu5pfWkrYcMdjWG
```

Logging this value next to each stored reply lets the recipe site look it up later. Include the ID whenever you report a request to Anthropic.